**Q: I'm checking a draft model against the initiating-coverage skill. What belongs under financing, and how should the cash flow statement finish?**

According to the cash flow statement template in Task 2 (Financial Modeling) of the initiating-coverage skill, in the equity-research plugin of Anthropic's financial-services repository, financing activities have five lines and a subtotal, and three cash rows end the statement:

```
FINANCING ACTIVITIES
Debt issuance
Debt repayment
Equity issuance
Dividends paid
Other financing

Cash from Financing

NET CHANGE IN CASH

Beginning Cash
Ending Cash
```

The template shows debt repayment and dividends paid in parentheses, as `(XX)`. After Cash from Financing come net change in cash, beginning cash and, as the final row, ending cash.